**Comparison: A Bash FTP Script and a TypeScript REST Route**

According to Anthropic's Code Modernization Playbook, older integration patterns are a significant burden to maintain, because point-to-point connections grow into tangled webs of dependencies and file transfer protocols have trouble meeting real-time needs. Its before-and-after sample code, from a logistics scenario using Claude Code, shows the file-transfer problem directly.

The legacy side is a Bash script. It fetches partner CSV files from an FTP server with `mget PARTNER_SHIPMENT_*.csv` and then runs this loop:

```bash
for file in PARTNER_SHIPMENT_*.csv; do
  ./process_shipment.pl $file  # No error handling
  mv $file ./processed/
done
```

The modern side is a POST route for real-time shipment creation, which opens with a chain of middleware, meaning functions that run before the main handler:

```typescript
this.router.post('/api/v2/shipments',
  this.authenticate,
  this.validateRequest(ShipmentSchema),
  this.rateLimit,
```

| Aspect | Bash FTP script | TypeScript route |
|---|---|---|
| Input | CSV files that partners upload every 4 hours | A request to `/api/v2/shipments` |
| Processing | One file after another, through a Perl script | One shipment created per request |
| Checks on incoming data | None shown in the script | Authentication, schema validation and rate limiting |
| Errors | No error handling | A try/catch block that calls `this.handleError(error, res)` |
| Outcome | The file moves to `./processed/` | HTTP 201 with the new `id`, status `'CREATED'`, a `trackingUrl` and `_links` |
| Notification | None shown in the script | A `SHIPMENT_CREATED` event broadcast on an event bus |

The event broadcast follows the 201 response inside the same try block, and the playbook labels it as the step for real-time notifications.